What does Claude see when a tool crashes inside the beta SDK tool runner? It receives the exception's message, plus the exception type when the SDK is Python, but no complete stack trace. The runner's default is to catch the failure and pass it along so that a suitable response can follow. The error travels as a tool result flagged with `is_error: true`.